**Q: I lead a backend team, and we want a reference for asking Claude Code to build something substantial from scratch rather than fix a bug. Does Anthropic show how to lay out such a request?**

Look at the "well-structured prompt example" in the appendix of Anthropic's guide "Scaling agentic coding across your organization". It asks Claude Code for a user management REST API with this task:

```
claude-code --task "Build a complete REST API for user management with authentication, validation, and comprehensive testing"
```

Beneath the task, the project requirements are set out under labeled headings. These include the tech stack, functional requirements, expected API endpoints and data model requirements.